An organization may want Claude Code to permit a few MCP servers by URL or command while also shutting out specific ones. A single policy handles both. To block a server purely by what it is called, the administrator puts a name entry in the denylist in managed settings, and a server named `dangerous-server` then fails to load whatever the allowlist says.

```json
{
  "allowedMcpServers": [{ "serverUrl": "https://mcp.sentry.dev/*" }],
  "deniedMcpServers": [{ "serverName": "dangerous-server" }]
}
```

The pairing uses the keys `allowedMcpServers` and `deniedMcpServers`.